Three hours into a refactoring session, Arjun's Claude Code conversation jams. Each new message fails with HTTP 413, and so does `/compact`. Earlier that week a turn had ended with the text "ZlibError fetching". His employer routes traffic through a gateway that limits request size.

Both symptoms were addressed in Claude Code 2.1.332 (November 25, 2026):

- **The 413 loop.** The release improved recovery for long conversations behind a proxy or gateway with a request size limit, where every message and `/compact` failed with a 413.
- **The cryptic error.** When a proxy or gateway cuts or damages a compressed response, the turn ends in plain words instead of the raw "ZlibError fetching" text. This improvement concerned the error message.

Arjun should run `claude --version` and upgrade if he is on a release older than 2.1.332.